**In a Zoom Video SDK Unity project, I only need to dispose of the wrapper when the user leaves the session, right?**

Leaving is one of two triggers, and a scene switch is the other. The Unity Lifecycle Workflow document in the partner-built Zoom plugin (anthropics/knowledge-work-plugins on GitHub) gives this as the last step of its operational sequence: "Cleanly dispose resources on leave or scene switch." Its flowchart ends the same way, with "Leave session" leading to "Dispose wrapper/resources." If your app changes Unity scenes, that change calls for the same clean disposal as leaving the session does, so cleanup tied only to leaving covers one of the two cases.